**Which value wins when a developer and an admin set the same Claude Code key**

When a developer sets a key in a personal settings file or passes it through `--settings`, and the organization sets the same key, Claude Code uses the organization's value, aside from a set of documented exceptions. Developers' allow rules are combined with the organization's allow rules, and an admin who doesn't want that can lock the list. The organization's values win because they sit at the top of the settings hierarchy, the tier occupied by both endpoint-managed settings and server-managed settings.